**From 20 to 256: room for large strict toolsets**

An agent with 60 tools, all marked for strict tool use, exceeds what Claude Sonnet 5.5 allows in a single Claude API request, since that model's ceiling is 20. The same toolset fits on Claude Sonnet 5.6, where the per-request ceiling is 256. These counts belong to the schema complexity limits, which are higher on Claude Sonnet 5.6 than on Claude Sonnet 5.5.